Adversarial re-derivation is the check that the claude-tag-oncall charts reference tells Claude to run before any oncall chart uploads. It works from the raw rows and not from the chart. The pass covers every headline number; that every coloured interval or gap maps to a stated problem, and every stated problem to a coloured interval or gap; that the breakdown sums; that one timezone runs throughout; and that the caption's takeaway is entailed by what the picture shows.